Priya runs the backend of a tutoring app whose thousands of students all reach Claude through her company's account. She wants each request her server makes to be tied to the particular student it serves.

The Claude API has a beta endpoint for this, Create User Profile, at `POST /v1/user_profiles`. A platform calls it to register one of its end customers, and the response contains an ID for that customer. The platform then sends that ID on the requests it makes for the same customer. Priya's signup code can call the endpoint when a student joins and save the returned `id` next to the student's database row. Her own row key can travel in the other direction, as `reference_id` inside `external_user_details`, so the profile carries her reference for the student too.